**Running an allowed program directly instead of giving up**

A permission rule in Claude Code can permit a program while not permitting the same program via `xargs`. That mismatch used to end with Claude abandoning the step; from version 2.1.348 of December 15, 2026, Claude called the program directly instead. The improvement applied in two places, `dontAsk` mode and `claude -p`.